**Q: Can I set a default for all plugins in a marketplace with the Claude Enterprise Plugins API? Also, where do I get the marketplace ID?**

Yes. First find the ID with `GET /v1/organizations/plugin_marketplaces`. To look up that one marketplace, call `GET /v1/organizations/plugin_marketplaces/{marketplace_id}`.

Then send `POST /v1/organizations/plugin_marketplaces/{marketplace_id}`, which sets the default installation setting for the plugins in that marketplace. An installation setting is the control over who can use a plugin.

All three calls need an Enterprise Admin API key. The two lookups are `GET` requests and accept the `read:plugins` scope. Changing the default is a `POST` and accepts `write:plugins`.